**Why two colleagues see different browsers**

Two translators share an office, and both use Claude Desktop. When Marek asks Claude to look up a glossary online, the work happens in his own Chrome window. When Ana asks for the same thing, a browser opens beside her conversation instead. They suspect one installation is broken.

Neither is. Marek already uses Claude in Chrome, the extension that lets Claude work in a person's own Chrome browser, and for people who already use it, it stays the default. Ana doesn't use the extension, so her default is the built-in browser, which comes with Claude Desktop for macOS, Windows, and Linux (beta) on Pro, Max, Ultra, Team, and Enterprise plans, unless an organization's owner has turned it off.

Either of them can change the default at any time with the **Preferred browser** setting.